A backup job that saves a copy of each plugin's files and records its settings never changes anything in Claude Enterprise. Through the Plugins API, that job runs on an Enterprise Admin API key with `read:plugins`. Removing a plugin is different, and it can affect a member's personal plugin too. Deletion, along with uploads of plugins and versions, the choice of served version, and installation setting changes, requires `write:plugins`.